**Sorting guide: where each piece of text belongs in a Claude request**

An application gathers text from many places during a session. Mid-conversation system messages, available on select models, suit only some of it. Ask two questions about each piece.

**Who wrote it?** Supported models, Claude Sonnet 5.6 among them, treat system content as operator instructions and follow it. Text from outside the conversation gains operator-level authority if you paste it into a system message. Raw tool output, retrieved documents and web content therefore stay in `tool_result` blocks, and your jailbreak and prompt-injection mitigations remain necessary.

**Which product carries it?** For an instruction you wrote as the operator, the mechanism differs. The Messages API expects a message with `role` `"system"` appended to `messages` at the spot where the instruction starts. Claude Managed Agents expects a `system.message` event.

| Text | Destination |
| --- | --- |
| A help article returned by your search tool | `tool_result` block |
| Your new rule on tone, Messages API | Appended `role: "system"` message |
| Your new rule on tone, Managed Agents | `system.message` event |
| Conversion rates for a result-only calculation on Claude Sonnet 5.6 | The user message, before the question |

The last row covers a model-specific caution. Suppose a user asks Claude Sonnet 5.6 for a recipe quantity in grams and wants only the number. A system message with instructions or reference text directly after that question can lead to a wrong answer. Put the text first and the question second, both within the same user message.